**Does the README need an "experimental" badge?**

The maintainer of an open-source flashcard generator has added an option that lets Claude work through a topic before writing cards. The project's README has a table of the Claude Platform features it depends on, with columns for release status and data retention eligibility, and a contributor has penciled in "beta?" for the new row.

The feature is thinking, the work Claude does before it answers, and its status is stable. The experimental badge can go.

In the second column, thinking is eligible for ZDR, which stands for zero data retention. That eligibility carries a caveat that the table should repeat: restrictions apply to Covered Models. A faithful row reads "Thinking: stable; ZDR eligible, with restrictions for Covered Models", and dropping the last clause would overstate the eligibility.